A computational biologist at a biotech company has her paired expression and chromatin data registered and ready. She wants starting settings for the model and a way to see how training went.

The scvi-tools skill in Anthropic's bio-research plugin supplies both in its reference for MultiVI, a deep generative model for RNA and ATAC from the same cells. With `mdata` as the prepared MuData object, the model has 20 latent dimensions, two encoder layers and two decoder layers.

```python
model = scvi.model.MULTIVI(
    mdata,
    n_latent=20,
    n_layers_encoder=2,
    n_layers_decoder=2
)

model.train(
    max_epochs=300,
    early_stopping=True,
    early_stopping_patience=10,
    batch_size=128
)

model.history['elbo_train'].plot()
```

Training runs for at most 300 epochs with a batch size of 128, and early stopping is switched on with a patience of 10. The final line is the reference's training check: it plots the `elbo_train` entry of the model's history.